# Decision guide: which marker applies in the run1-toml port?

The rulebook for porting toml 0.10.2 to TypeScript (examples/run1-toml/RULEBOOK.md in anthropics/code-migration-kit-with-claude-code) gives agents three greppable, exact-format markers: TODO(port): for a deferred decision, PERF(port): for known slow code, and BUG(port): <repro>, which amendment A2 added. "Parity" below means checking the port's behavior against Python's.

**The Python code has a defect.** Reproduce it bug-for-bug and mark it BUG(port): <repro>. Parity asserts the defective output, and the fix waits until after parity.

**An index access could raise IndexError in Python.** Replicate the throw with a bounds check, or carry a marker. A2 states that "Silent undefined is a defect."

**A nullability or union-type contract is unclear.** Look it up in migration/inventory.tsv instead of deciding it. If the site is absent, that is an inventory bug: flag it, use the most conservative type, add TODO(port) and keep moving.

**load() receives a file-like object.** The port accepts only a string path or an array of paths, so add TODO(port) and throw TypeError. Parity scenarios do not exercise this case.

**A float prints in a different exponent form**, such as 1e-05 vs 0.00001. The divergence is accepted with a marker and parity-normalized.

**A float is non-finite.** No TODO is allowed here. The output must be exactly nan, inf or -inf.

Whatever markers a file collects, it finishes with this line:

```ts
// PORT STATUS: confidence=<high|medium|low> todos=<N>
```